`action` is mapped twice when an Anthropic Compliance API `org_security_control_attestation_updated` activity becomes an Open Cybersecurity Schema Framework (OCSF) 1.6.0 event. It selects the `activity_id`, and it is also copied unchanged to `unmapped.action`. The copy is needed because `changed` and `renewed` both map to `3` (Update). A renewal therefore contains these attributes:

```json
{
  "activity_id": 3,
  "type_uid": 300403,
  "unmapped": { "action": "renewed" }
}
```